**If the script behind my `Client` element crashes, does the whole pane go blank?**

No. In a Claude Code mod, a `Client` is a region drawn by a second file of yours, used for animation and pointer input. When that file fails in the terminal, only the `Client`'s region changes. A dimmed line takes its place, for example:

```text
my-mod: Client client/spinner.js: boom
```

Here `my-mod` is the mod and `client/spinner.js` is the file the `Client` was running. The rest of your drawing still shows, so the other elements in the same pane remain visible around that line. This is how the terminal displays the failure.